"AI Fluency: Framework & Foundations", a Claude Academy course, holds that effective AI collaboration has two requirements. One is practical skills. The other is a fundamental shift in how people think about working with AI. The course presents the two as jointly necessary, so neither the skills nor the change in thinking is treated as enough without the other.